"Approve and run" is the control that Claude Code Action maintainers select to start every waiting workflow on a pull request from an outside contributor, meaning a pull request from a fork whose author does not have write access. The contributing guide of anthropics/claude-code-action places a step before it: maintainers first review the changes, including any to workflow files and test scripts. New commits can need a new approval.